"Review round 0" is what league organizers see on a youth football scheduling site when the agent's first fixture list goes for checking. They report it as a bug.

The site uses outcomes in Claude Managed Agents (beta, header `managed-agents-2026-04-01`), where a grader evaluates the agent's work against a rubric. Each time the grader begins evaluating one iteration loop, the session emits this event:

```json
{
  "type": "span.outcome_evaluation_start",
  "id": "sevt_01def...",
  "outcome_id": "outc_01a...",
  "iteration": 0,
  "processed_at": "2026-03-25T14:01:45Z"
}
```

The number is correct. `iteration` is a 0-indexed revision counter, so `0` marks the first evaluation, `1` marks the re-evaluation after the first revision, and the count continues from there. The site can add one to show "round 1", or label the raw value as the number of revisions made so far.